**The `-e` option of the MCP Inspector**

The `-e` option passes an environment variable to the MCP server that the MCP Inspector, a testing tool for MCP servers, starts. Add it to the end of the `npx` command. For a Python server that reads its API key from `ROOMS_API_KEY`:

```bash
npx @modelcontextprotocol/inspector python path/to/server.py -e ROOMS_API_KEY=YOUR_KEY
```

Setting the variable in your terminal isn't enough, since the Inspector doesn't pass it on to the server. Use `-e` for any other variable the server reads, such as the URL of a test API.